Once a Python program has asked Claude for a schema-matching reply, it needs to pick up the parsed result. With the Claude API's structured outputs feature in the Python SDK, the request goes through `client.messages.parse()` with an `output_format` class, and the result is found on the returned object under `parsed_output`, as the last line shows:

```python
from pydantic import BaseModel

class Classification(BaseModel):
    category: str
    tags: list[str]

client = Anthropic()
response = client.messages.parse(
    model="claude-opus-5-6",
    max_tokens=1024,
    output_format=Classification,
    messages=[{"role": "user", "content": "Classify this feedback: Great product, but the delivery was slow."}],
)
print(response.parsed_output)
```